The "Common Room Signal Types — Interpretation Guide", included with the Common Room plugin's account-research skill, assigns meanings to posting activity under its 2nd-party community signals. A new community post shows someone who is actively engaged and has a question or idea. A reply or reaction to a post counts as community participation. A newly started forum thread means the person is seeking help or sharing feedback, and the guide notes that this person can be engaged directly.